Half off every token, cached tokens included, is the price Claude Platform offers for work that can wait up to a day. Suppose a team has a large set of Claude API requests whose answers aren't needed until tomorrow. By accepting delivery at an unspecified moment inside a 24-hour window, the team pays 50% less with no cut in quality. The feature that makes this exchange is the Batch API.